`MessageCreateParams`, brought in with `using Anthropic.Models.Messages;`, holds the settings of a Messages request in the Anthropic C# SDK. Its properties include `MaxTokens`, `Model` and `Messages`:

```csharp
using Anthropic.Models.Messages;

MessageCreateParams parameters = new()
{
    MaxTokens = 1024,
    Messages = [new UserMessageParam { Content = "Hello, Claude" }],
    Model = Model.ClaudeOpus5_6,
};
```

An object like this can be handed to `client.Messages.Create` for a complete response, or to `client.Messages.CreateStreaming` for a streamed one, since both methods accept the same type.